No script on a thread survives when Anthropic's safety check ends the turn, or when the thread turns out not to be allowed to run or to use its model. In Claude Managed Agents (beta) with async tools, the server ends the scripts in both situations and closes their calls, and an answer sent for a closed call has no effect on that call. The safety case arrives as a `session.error` event, and the permission case as an `exhausted` error (`retry_status` type `exhausted`). Both fall outside the category of stops, most of which leave scripts open.